`with-network-secrets`, the prefix that lets a setup script command use a Claude Code cloud environment's network secrets, affects how quickly sessions start. Normally the environment cache, a filesystem snapshot taken after the setup script first runs, lets later sessions skip the script. A script containing `with-network-secrets` can instead run again in each new session, and those sessions can take longer to start.